# How to pause a contractor's access on a Claude Enterprise plan

Contractors and other people who work with your organization only part of the time do not have to be removed and re-invited whenever an engagement pauses. Claude Enterprise plans offer a seat status called **No seat assigned**, which takes away a member's access to Claude for a while and leaves them in the organization. Seat changes of this kind are made by Admins and above.

**To pause access:**

1. Open **Organization settings > Members**.
2. Locate the person whose access should stop.
3. Open the dropdown in the **Tier** column for that person.
4. Choose "No seat assigned."

**To bring access back** on a plan that uses the single Enterprise seat, follow the same four steps and choose "Enterprise seat" in the last one.

While the pause lasts, the person is still listed as part of your organization, but Claude is unavailable to them until a seat is assigned again. They are also left out of the count against your organization's seat limit during that time.

The procedure works the same way for someone who arrived through automated user provisioning. If a contractor was added by JIT or SCIM provisioning and received a seat on arrival, an Admin or a higher role can still open **Organization settings > Members** afterward and remove that seat assignment by hand.

Keep in mind that each seat belongs to one named individual. Reassignment is intended for ordinary team changes, such as someone joining, leaving or changing roles, and is not designed for rotating a single seat among several active users.